**Making look-alike connectors easy to tell apart**

Staff at a property management firm keep picking the wrong connector in Claude Desktop. The administrator, Inés, set up one for the maintenance tickets and one for the lease records, and the two look nearly the same in the list. She has tried longer names without much success.

A picture solves this. In third-party (3P) deployments, Claude Desktop v3.1623.0 (2026-10-20) added an optional `icon` to entries in `managedMcpServers`, the setting that lists the organization's managed MCP servers. It works for both remote and local entries, and the image is shown so that users can tell connectors apart.

The value is a PNG or JPEG image written as a base64 `data:` URI. The URI can be up to 4,096 characters long, so Inés needs an image small enough to fit once encoded.